**Why the memo looks plain in the chat**

Wei asked Claude for an investment memo in Word with committee-ready formatting. What he sees in the conversation looks plainer than expected: the headings barely stand out and the competitor table seems rough. He is about to ask Claude to redo the layout.

He should look at the real file first. Claude's in-chat preview may not show the final typography, spacing hierarchy and formatted tables that the generated document has. Downloading the memo and opening the actual Word file shows the complete output, and Wei can continue editing it there. Judging the formatting from the file tells him whether a redo is needed at all.

The memo workflow with financial data connectors uses capabilities available to Claude Enterprise customers.